# Side by side: setting and clearing a ZDR mark in the Claude API Python SDK

A mark on a user profile tells Anthropic that a platform established an end customer's eligibility for zero data retention (ZDR). End customers are the platform's own customers. Setting and clearing the mark use one beta method and one beta, `platform-efs-attestation-2026-11-05`.

```python
import anthropic

client = anthropic.Anthropic()

# Set
client.beta.user_profiles.update(
    "uprof_011CZkZCu8hGbp5mYRQgUmz9",
    policy_attestations={
        "efs_edc_20261119": {
            "type": "list",
            "eligibility_list_id": "elst_011CZkZEw1jJdr7oATSiWoB2",
        },
    },
    betas=["platform-efs-attestation-2026-11-05"],
)

# Clear
profile = client.beta.user_profiles.update(
    "uprof_011CZkZCu8hGbp5mYRQgUmz9",
    policy_attestations={"efs_edc_20261119": None},
    betas=["platform-efs-attestation-2026-11-05"],
)
```

**Value.** Setting a list-based mark sends the ID of the eligibility list version that the customer was matched against. Clearing sends `None`, the Python form of `null`.

**Order relative to traffic.** A mark comes before the traffic it covers. When a profile is replaced, for example, the new one is marked before any request carries its ID. Profiles shouldn't change, and a necessary change shouldn't happen more than once in any 30-day period. Clearing runs in the opposite order: stop sending the customer's requests with ZDR, then update the profile. The update doesn't stop those requests for you.

**Confirmation.** A set mark shows up in the response's `policy_attestations`. A cleared mark is confirmed by absence, since `efs_edc_20261119` is gone from that field.

**A failure specific to setting.** If Anthropic has retired the version that the `elst_` ID names, the request returns `400`. Match the customer against the newest version of the list and send that version's ID.

**A condition specific to clearing.** When you end ZDR for a customer, remove the mark only if they don't also have Enterprise Frontier Safeguards through you.